**Cancelled in-flight scans in Claude Code Security**

If Claude Code Security scans that were in progress for a project get cancelled, the Compliance API reports the event at the project level. The record returned by `GET /v1/compliance/activities` has a number in `scans_cancelled` and the scan project's tagged ID in `scan_project_id`. Its `type` value is `claude_code_security_scan_cancelled`, which differs from `claude_code_security_scan_created`, the type used when a scan starts.